**`client.beta.organization.webhooks`: create, retrieve, update (Anthropic Python SDK, beta)**

`client.beta.organization.webhooks.create(**params)` creates an organization webhook endpoint with POST /v1/organizations/webhooks and returns a `BetaNewOrganizationWebhookEndpoint`. Two other beta methods on this Anthropic Python SDK resource return a different type, `BetaOrganizationWebhookEndpoint`: `retrieve(webhook_endpoint_id)`, which calls GET /v1/organizations/webhooks/{webhook_endpoint_id}, and `update(webhook_endpoint_id, **params)`, which calls POST /v1/organizations/webhooks/{webhook_endpoint_id}. In the code, `client` is the SDK client and `params` is a dictionary of request parameters.

```python
new_endpoint = client.beta.organization.webhooks.create(**params)
endpoint = client.beta.organization.webhooks.retrieve(webhook_endpoint_id)
endpoint = client.beta.organization.webhooks.update(webhook_endpoint_id, **params)
```